**MCP connection retries aren't guaranteed**

An MCP connection links an agent to an MCP server and the tools that it offers. On a self-hosted Claude Managed Agents server, some of these connections aren't attempted again after they fail. The tools can then stay missing from the session, and getting them back might require starting a new session.